The project-artifact skill, from the anthropics/claude-plugins-official repository, tells Claude always to pull pull-request state live when building a software project's status page. The repos, author and branch prefix to query come from the project's config. On a first build there is no config yet, so Claude uses the repo of the current working directory, takes the current `gh` (GitHub CLI) user as the author, and adopts whatever branch prefix the project's branches actually use. Those values are recorded in the config afterwards.